**Q: We've run a Claude tool loop for a while and want to add thinking. Does it work there, and what changes for our code?**

Thinking works inside a tool loop on the Claude API, where Claude requests a tool and your application returns the result. Your code's new job is to send the thinking blocks back. Return each assistant turn exactly as it came, including `redacted_thinking` blocks, because a block that was edited, reordered or dropped from a run of blocks triggers a 400 `invalid_request_error`. Keep the blocks in the assistant message they came from, since a `user` message can't contain them. Thinking with tool use also has rules covering changes made during a turn, tool choice, and where thinking appears, so review those three areas of your loop.